# Questions about repository skills in Claude Managed Agents

A team keeps its skills in a GitHub repository and mounts that repository into Claude Managed Agents sessions as a `github_repository` resource, one of the entries in the `resources` array of `client.beta.sessions.create`. These are the questions that come up first.

**When does the code arrive in the container?**
The clone happens while the session initializes, so the files are in place before the agent begins execution. From then on the agent works with `git` through the `bash` tool and can read, edit, commit and push.

**Where must the skills live?**
They belong in `.claude/skills` at the root of the repository. Mounting the repository loads them. This applies to cloud sandboxes only.

**A teammate merged a new skill an hour into a session. Will the running agent get it?**
No. Skill discovery runs once per session and uses the repository state that was checked out at session start. A session created afterwards, from a checkout that contains the skill, picks it up.

**How can we try skills that exist only on a feature branch?**
Set the optional `checkout` field to `{type: "branch", name: "..."}`. To fix an exact revision, use `{type: "commit", sha: "..."}`. With no `checkout`, the session gets the repository's default branch.

**Can we swap in a different repository partway through?**
A repository stays attached for as long as the session lasts. A different set of mounted repositories means creating a new session.

**Is starting new sessions on the same repository slow?**
Repositories are cached, so later sessions that use a repository already mounted before start faster.